**Lab exercise: build the input for a headroom report**

*Goal.* Collect your organization's configured Claude model limits with the Rate Limits API and the Python SDK, ready to compare against past usage.

*Setup.* Place an Admin API key in `ANTHROPIC_API_KEY`, the variable that the default client and the CLI read.

```python
import anthropic

client = anthropic.Anthropic()

for entry in client.organization.rate_limits.list():
    if entry.group.type != "model_group":
        continue
    print(", ".join(entry.models))
    for limit in entry.limits:
        print(f"  {limit.type}: {limit.value}")
```

*Questions and answers.*

1. **Is pagination handled?** Yes. Iterating over the result of `list()` fetches further pages as needed.
2. **What breaks if the `if` block is deleted?** Entries that aren't model groups have a null `models`, and joining it fails.
3. **Is `entry.group.type` always there?** It is. Every entry's `group` object includes `type` and `id`. The `type` values are the ones accepted by the `group_type` query parameter, which can restrict the list to one group type in the request itself.
4. **Which fields should not identify a group in the report?** Avoid `group.display_name`, a display label such as `Claude Sonnet 4.x` that might change and appears on `model_group` entries only. Avoid `models`, which changes when Anthropic moves a model between groups, and the entry's own `id`, which is different in each organization. Use `group.id`.

*Extensions.* Fetch past usage from the Usage and Cost Analytics API and set it beside these limits to review headroom. A second monitoring job can audit workspaces by checking that their overrides equal what your provisioning automation expects.